A Compliance Access Key holding `read:compliance_org_data` can read a Claude Enterprise organization's connector blocks, but that scope works only as long as the Compliance API is enabled. An Admin API key is the alternative, and it needs `read:connectors` or `read:org_audit`. These are the credentials taken by List Connector Request Blocks, the beta Claude API endpoint that lists blocks on asking for directory connectors in claude.ai.